Extending the benefits of AI beyond the tech sector is a commitment that Anthropic describes as broader than any one program. One effort that Anthropic counts as part of it places early-career fellows trained in AI inside nonprofits. Anthropic is partnering with CodePath and Social Finance to run that effort, which is called Claude Corps.